**Q: Someone told me a Netomi executive said a sale can be a bad thing. That sounds backwards for a company serving retailers. What did he mean?**

The remark came from Justin Wexler, President of Netomi, who acknowledged that it might seem counterintuitive. His argument was that the brand wins the moment, but if the customer returns the product and calls support, they might swear off the whole brand. Speaking about how Netomi's Agentic Digital Experience (ADX) changes the work, he said digital teams can now direct how the enterprise's collective judgment shapes millions of individual customer relationships, with customer lifetime value as the main objective.